Terms accepted, a platform engineer at a crop-planning service for farm cooperatives opens a ticket titled "finish safeguards setup" and starts guessing at the next configuration tasks. The service runs on Claude Models on Google Cloud (Anthropic managed).

Guessing is the wrong move here. When a company offers Enterprise Frontier Safeguards (EFS) to customers on Claude Models on Google Cloud (Anthropic managed) or Claude Platform on AWS, the steps that follow acceptance of the terms come from its Anthropic account team. The engineer should ask that team for them. Holding the steps is still not permission to begin: the company starts them only after the account team confirms that its organization can offer EFS to its customers. The ticket's real order is to request the steps, wait for that confirmation, and then carry out the setup as the team describes it.